**Anthropic already gave our AWS account a data retention exemption. Any risk in linking that account for user profiles?**

Yes, a real one. Linking an AWS account or Google Cloud project in Anthropic's Verification Portal can change its access, and that includes ending access Anthropic already gave it. A data retention exemption is exactly the kind of access that can end. You also have no way to back out on your own, since a platform can't unlink an account or project itself. Whenever the account or project already has access of its own, ask your Anthropic account team before you link it. And if you want zero data retention or Enterprise Frontier Safeguards for an AWS account, the link must start from AWS instead of the portal; your account team can explain how.